**Grouping security controls by area**

Security controls returned by the Claude Compliance API's security posture endpoint can be sorted by area. Claude Code has an admin console group (`claude_code_admin_console`) and a managed settings group (`claude_code_managed_settings`). Cowork has an admin console group (`cowork_admin_console`) and a desktop device management group (`cowork_desktop_mdm`), and Chats has `chats_desktop_mdm`. The rest are `capabilities`, `connectors_integrations`, `data_privacy`, `healthy_adoption` and `identity_access`. The list can grow, so an unfamiliar value gets a group of its own. Each control carries its area in the `section` field.